**Getting a 400 when I send `tool_addition` after a paused turn, though a text system message works in the same spot. Why?**

Placement rules on the Claude API are stricter for tool changes than for text. A `role: "system"` message holding a tool-change block such as `tool_addition` (beta `mid-conversation-tool-changes-2026-07-01`) has to come after a user message. The turn carrying your `tool_result` blocks qualifies.

Your spot is directly after a paused assistant turn that ends in a server-tool result. The API accepts a text-only system message there, which explains why that test passed, but it returns a 400 for a tool change. Resume the paused turn first, then append the system message with the tool change once a user message precedes it.